Before running a Clay search for leads, Claude is instructed to state the estimated credits, because both tools involved are metered. Those tools are `find-and-enrich-company`, which returns look-alike companies, and `find-and-enrich-contacts-at-company`, which returns the people at those companies. The instruction is part of lead-finder, a skill in Anthropic's Small Business plugin, where Clay stands as a peer of Apollo and the search goes to whichever one the owner has connected.